**`client.organization.plugins.update` (Python SDK, Plugins API)**

`client.organization.plugins.update` changes which version of an organization-owned plugin members are served, using the Claude Enterprise Plugins API. Its only updatable field is `served_version_id`, which is required. The request returns `400` if the body omits the field, sets it to `null` or contains any other field. It also returns `400` if the value is `latest` or lacks the `pluginver_` prefix.

```python
import anthropic

client = anthropic.Anthropic()

plugin = client.organization.plugins.update(
    "plugin_01Hq3vX8kZcN2mB7pR4tY9wL",
    served_version_id="pluginver_01Jd5sK2nQ8wE4rT6yU1iO3p",
)

print(f"served_version_id: {plugin.served_version_id}")
```